**`{"type": "automatic"}` restores default replies**

`{"type": "automatic"}` is the `reply_mode` value that brings a Slack channel back to Claude's default behavior in Claude Tag. Update Slack Channel takes it inside the `settings` object:

```json
{"settings": {"reply_mode": {"type": "automatic"}}}
```

Sending `null` doesn't work as a reset, since a channel that stores a reply mode answers `null` with `400`. These rules belong to the Claude Tag API, which is in beta and available to Claude Enterprise organizations only.